**`/chat/spaces/{spaceId}/members`**

`/chat/spaces/{spaceId}/members` is the Zoom Team Chat API path for the membership of a shared space. It accepts three methods: GET lists the members, POST adds members to the space, and DELETE removes members from it. The Zoom plugin's Team Chat reference files all three under the Shared Spaces tag with these operation IDs.

```
GET    /chat/spaces/{spaceId}/members  listSharedSpaceMembers
POST   /chat/spaces/{spaceId}/members  addSpaceMembers
DELETE /chat/spaces/{spaceId}/members  deleteSpaceMembers
```